The ip-clause-review skill in Anthropic's claude-for-legal ip-legal plugin produces a memo whose issues are counted under four severity markers: 🔴, 🟠, 🟡, and 🟢. Its pre-delivery quality checklist requires specific replacement language for every 🔴 and 🟠 issue. The checklist also asks for confirmation that cross-clause consistency was checked, meaning the IP clauses were compared against one another and not only reviewed clause by clause.